# Who sees what: outer session and analyzer compared

Two actors share the work when a Claude-powered app is hill-climbed, meaning changed round by round against a fixed eval with a train split and a held-out test split. The outer session runs the loop. The analyzer is one subagent, spawned with the Claude Code Task tool, that proposes the next change.

| | Outer session | Analyzer |
|---|---|---|
| Lifetime | Spans the rounds | Fresh each round |
| Transcripts | Reads none | Reads train only |
| Basis for its work | Scores | Train scores and train traces |

The short lifetime serves the outer session: because a new analyzer does the reading each round, transcript content never builds up in the outer context. The restricted views serve the measurement: since the proposer never sees anything but train, the test set has no path into a change.

Besides the previous round's train traces, the analyzer receives two score files cut down to train rows. They answer different questions:

- `results.jsonl` shows how each case scored on every metric.
- `trajectory/scores.tsv` shows how each case has moved over all the rounds so far.

Three more inputs frame the proposal. The first is the current version of the artifact under iteration. The second is the agreed scope with its off-limits list. The third is the metric this round targets, which in round 1 is the goal agreed with the user, accompanied by the guardrail metrics that the change has to hold.